# stdio versus sse/http in mcp-builder's evaluation.py

The `scripts/evaluation.py` harness in the mcp-builder skill, part of Anthropic's anthropics/skills GitHub repository, tests an MCP server by having a Claude model answer questions with the server's tools. It connects over one of three transport types, picked with `-t`/`--transport`: `stdio` (the default), `sse` (Server-Sent Events) or `http` (Streamable HTTP). The three fall into two groups with different flags and different checks.

| | stdio | sse and http |
|---|---|---|
| Who starts the server | The script launches and manages it; do not run it manually | You start it separately before the evaluation |
| Flags | `-c`/`--command`, `-a`/`--args`, `-e`/`--env` | `-u`/`--url`, `-H`/`--header` |
| Check on a connection error | The command and arguments are correct | The URL is accessible and the headers are correct |

With stdio, `-c` gives the command that runs the server, such as `python` or `node`. The `-a` flag supplies that command's arguments, such as `server.py`, and `-e` passes environment variables written as `KEY=VALUE`.

```bash
python scripts/evaluation.py \
  -t stdio \
  -c python \
  -a my_mcp_server.py \
  -e API_KEY=abc123 \
  -e DEBUG=true \
  evaluation.xml
```

With sse or http, `-u` holds the MCP server URL and each `-H` holds an HTTP header written as `'Key: Value'`.

```bash
python scripts/evaluation.py \
  -t sse \
  -u https://example.com/mcp \
  -H "Authorization: Bearer token123" \
  -H "X-Custom-Header: value" \
  evaluation.xml
```

One further piece of advice on connection errors in the skill's evaluation guide is not tied to a single transport: make sure any required API keys are set, either in environment variables or in headers.